Nothing has appeared in the tracing tool of a library's book-recommendation chatbot, and the developer can't tell whether Claude tried to send anything or tried and failed.

The OpenTelemetry settings page in the Claude Console (https://platform.claude.com/settings/opentelemetry) answers that. It lists each destination, meaning each OTLP endpoint set up to receive Claude API spans, with a **Delivery** column:

| State | What it means |
| --- | --- |
| **Healthy** | The last delivery succeeded. |
| **Failing** | The last delivery failed. Hover over it to see the error. |
| **No data** | The API hasn't tried a delivery yet. |
| **Disabled** | The destination receives no spans. Hover over it to see why. |

His row says **No data**, so no delivery has been attempted, and he sends a test request in a workspace that the destination covers. The state can be up to a minute late, so he waits before reading it again.